**I'm new to the claude-for-legal litigation plugin. In matter mode, how does /chronology know what my case is about and where the files are?**

It reads them from your configuration. `--matter` mode is the default for in-house litigation counsel, and in it the `/chronology` skill has Claude open the matter's own file:

```
~/.claude/plugins/config/claude-for-legal/litigation-legal/matters/[slug]/matter.md
```

Here `[slug]` is the matter's short identifier. That file provides the case theory, the key facts, the key dates and the pivot fact, which the skill uses when it tags events by significance. To find the documents, the skill also reads the default matter folder pattern from the plugin configuration file CLAUDE.md, which tells it where the files for that slug live.